Reading an ID from a freshly created Claude Managed Agents object in Go should wait until the error check has passed. Creating an agent or a session yields two results, the object and an `err`, from a call whose first argument is a context. This holds for `client.Beta.Agents.New` (check before `agent.ID`) and `client.Beta.Sessions.New` (check before `session.ID`).

```go
session, err := client.Beta.Sessions.New(ctx, anthropic.BetaSessionNewParams{
    Agent:         anthropic.BetaSessionNewParamsAgentUnion{OfString: anthropic.String(agent.ID)},
    EnvironmentID: environment.ID,
})
if err != nil {
    panic(err)
}
fmt.Printf("started %s\n", session.ID)
```